One box on the architecture diagram for a music school's lesson planner still reads "which API?". The developer needs a component that accepts a description of a finished term plan, checks drafts against criteria and keeps revising on its own.

The box should read Managed Agents API. It is the API on Claude Platform that supports outcomes, with Beta status and "All models" support, and it requires the header `managed-agents-2026-04-01`. An outcome tells a session what the result should look like and how to measure it. The planner starts one by sending the session this event:

```json
{
  "type": "user.define_outcome",
  "description": "Write a 10-week beginner violin plan",
  "rubric": { "type": "file", "file_id": "file_01..." },
  "max_iterations": 5
}
```

The rubric, a markdown document of criteria, is required. Only one outcome is supported at a time.